A sports-statistics company runs two Claude workloads in two clouds: match recaps on Claude Models on Google Cloud (Anthropic managed), and fan Q&A on Claude Platform on AWS. One developer hopes to reuse an old script that calls both endpoints of the legacy Usage and Cost API for each workload.

The script fits neither fully. On Claude Models on Google Cloud (Anthropic managed), the usage endpoint is the only part of the Usage and Cost API that is available. Cost figures for the recaps have to come from the Usage and Cost Analytics API or from the **Cost** page in the Claude Console.

For the fan Q&A on Claude Platform on AWS, the guidance is to use the Usage and Cost Analytics API instead of the Usage and Cost API. The Analytics API is in beta.